**Design note: a scheduled export from the Claude Code Analytics API**

*Goal.* Management wants a report that tracks team productivity over time, allocates Claude Code spend by team, shows where adoption pays off most, and supports the ROI case for expanding use. It should also place Claude Code's numbers next to those for Copilot and Cursor. The Claude Code Analytics API supplies the Claude Code side through exported daily metrics.

*Schedule.* The job collects the previous UTC day and runs more than an hour after that day ends. Activity typically becomes available within 1 hour of completing, and the API includes only data older than 1 hour in order to keep paginated results consistent. Running straight after midnight UTC could miss the final activity of the day.

*Backfill.* Past days can be requested when the report launches. The API retains historical analytics and specifies no deletion period. Each request covers one day, so the job loops over dates. Those calls are free, which means neither the backfill nor a rerun carries an API charge.

*Scope.* The export reflects Claude Code usage on the Claude API and no other deployment. It also omits people who sign in with a Claude subscription plan. If the report needs them, there are three routes: the Claude Enterprise Analytics API, which is limited to Claude Enterprise organizations; the Analytics dashboard in claude.ai, offered on Team and Enterprise plans; and OpenTelemetry export, which has no plan restriction.